Three hours into converting a publisher's back catalog of knitting patterns to a new format, the developer notices that spending is climbing and wants to put a ceiling on the job already in progress. With Claude Managed Agents, that is not possible if the session (the running instance of the agent) was created without a `budget`. The field, a hard dollar cap on the session's spend, can be introduced only in the `client.beta.sessions.create()` call.

For future jobs, the developer passes `budget` at creation whenever a cap might be wanted, in the shape `{type: "limit", max_list_cost: {amount, currency}}`, with `amount` in cents. Starting with a generous figure keeps the options open, because a budget that was set at creation can later be changed or removed through a session update, while a missing one can never be added.